A small-groups pastor oversees the Bible studies that meet during the week, and she wonders which parts of a Claude connection to her church data relate to her area. The Planning Center listing in the Claude marketplace names five tools that carry the `groups_` prefix:

```
groups_event_attendances
groups_events
groups_group_types
groups_memberships
groups_search
```

These five form the whole groups family among the 24 tools listed; the other nineteen start with `people_`. To work with them, she adds Planning Center to Claude with the "Add to Claude" button and connects with her own Planning Center account. She can then interact with her ministry data through natural conversation, and Claude only sees what her Planning Center permissions allow.